**Rule of thumb for 5 minutes vs. 1 hour in Claude prompt caching? We have a dozen prompts with very different traffic.**

Sort them by the usual gap between reuses. When a prompt goes to the Claude Messages API more often than every 5 minutes, leave it on the default 5-minute cache, since that entry keeps refreshing at no additional charge. When the gap is likely longer than 5 minutes but shorter than an hour, the 1-hour cache is the better fit. It costs extra, and you request it with a `ttl` (time to live) value:

```json
"cache_control": {
  "type": "ephemeral",
  "ttl": "1h"
}
```

A classifier prompt called every 30 seconds therefore stays on the 5-minute cache, and a report prompt called every 25 minutes moves to the 1-hour cache.